Some clients prefer to check on a graded task periodically instead of watching a live stream for `span.outcome_evaluation_end`. Claude Managed Agents (beta) supports that by recording grading status on the session object itself. After retrieving the session, the client finds entries that identify an outcome through `outcome_id` (for example `outc_01a...`) and give its verdict through `result` (for example `satisfied`). The list containing those entries is named `outcome_evaluations`.